**Q: I run rootless Docker. In the self-hosted sandbox demos from anthropics/claude-quickstarts, the session container can't connect to a service running on my own machine. Is there a supported way to let it through?**

A: There is. Launch `start.sh`, the script that builds the image and starts polling for sessions, with the `SANDBOX_DOCKER_RUN_ARGS` variable set to an `--add-host` flag:

```sh
SANDBOX_DOCKER_RUN_ARGS="--add-host=host.docker.internal:host-gateway" ./start.sh
```

Then, from inside the container, address the host by the name `host.docker.internal`. Both parts matter: the flag supplies the name, and whatever runs in the session has to use it. This is the fix the demos' runbook lists for a container that can't reach a host service under rootless Docker.